# Worked Example: Switching Claude On and Off in One Slack Channel

An administrator uses the Anthropic Terraform provider (public beta) to manage a Slack channel set up for Claude Tag. The resource type is `anthropic_beta_claude_tag_slack_channel`, and the first configuration looks like this:

```terraform
resource "anthropic_beta_claude_tag_slack_channel" "example_beta_claude_tag_slack_channel" {
  slack = {
    channel_id   = "C0456EFGH"
    workspace_id = "T0123ABCD"
  }
  settings = {
    enabled      = true
    instructions = "Keep replies short."
  }
}
```

Both strings in `slack` are required. Slack's channel identifier, `channel_id`, begins with `C` or `G`, and `workspace_id`, the identifier of the workspace that holds the channel, begins with `T`.

The Boolean `enabled` says whether Claude is on. Suppose workspace `T0123ABCD` stores `false`. The channel's `true` still turns Claude on in `C0456EFGH`. The text "Keep replies short." is far below the limit for `instructions`, which is 8,192 characters once leading and trailing white space has been trimmed. Null or blank text would clear the instructions.

Later the administrator turns Claude off in the channel:

```terraform
  settings = {
    enabled      = false
    instructions = "Keep replies short."
  }
```

Deleting the `enabled` line afterward would not be a harmless cleanup. When `enabled` is removed from the configuration or left out of it, Terraform clears the stored value, just as null does, and the channel inherits the setting. Claude is on when nothing sets `enabled`, so clearing the stored `false` can turn Claude on. The line `enabled = false` has to stay in the configuration to keep Claude off.